**`$.session` in the Claude Code mods API**

`$.session` is the mods API namespace that tells a Claude Code mod about the session its hooks are running in. `$.session.messages()` returns the transcript as a list of `{ role, text, toolUses }`. `$.session.usage()` returns context window use and plan limits. The namespace also gives the working directory, the model, and more. Hooks reach it through `$`, their first argument.

```javascript
// Inside a hook
const transcript = await $.session.messages()
const usage = await $.session.usage()
```